The Langfuse Observability plugin for Claude Code exposes four aspects of a session, according to its listing in the Claude marketplace: model calls, token usage, latency and agent execution flow. The listing attributes this visibility to the plugin's tracing, which instruments Claude Code sessions in an OpenTelemetry-compatible way and forwards the trace data to Langfuse.